A construction-software company has Claude check subcontractor bids against project specifications through the Claude API. Now and then the upload is a blank page or the wrong document, and the reply is three polite paragraphs about why no check is possible. The developer wrote a filter that discards these replies, but the output tokens are already billed.

A stop sequence solves this as a content-aware early exit. The developer picks a sentinel, a distinctive marker string such as `<CANNOT_REVIEW>`, registers it as a stop sequence on the request, and tells the model when to emit it:

```text
Check the bid against the specification.
If you cannot proceed, output <CANNOT_REVIEW>.
```

When the model emits the sentinel, the response stops there instead of spending tokens on an explanation. Unlike `max_tokens`, which the model never sees and which cuts text off mid-thought, this exit depends on the content.